"How will my people sign in?" asked a logistics manager whose dispatchers were about to start querying a Denodo Virtual DataPort database from Claude Desktop. Some had a username and password, and one already held a token.

The Denodo MCP Connector, the Claude marketplace extension that connects Claude Desktop to a running Denodo MCP Server, supports three authentication modes:

1. Basic Auth, which uses a username and password.
2. An OAuth bearer token, where the user pastes a static JWT (the token itself), optionally with automatic refresh via a refresh token grant.
3. The OAuth Authorization Code flow, where a browser window opens for the user to log in, and the connector handles token refresh silently from then on.

The dispatchers with a username and password match the first mode, and the one holding a JWT matches the second.